**Questions and answers: request settings after leaving Claude Sonnet 4.5 or Claude Haiku 4.5 for Claude Sonnet 5.6**

*Which beta headers can my Messages API code stop sending?*
Drop `context-1m-2025-08-07` and `interleaved-thinking-2025-05-14`. The second has no job left, because Claude Sonnet 5.6 runs adaptive thinking between tool calls on its own. Code that comes from Claude Sonnet 4 should additionally drop `output-128k-2025-02-19` and `token-efficient-tools-2025-02-19`.

*Why does my computer use request return a 400 error?*
Check for `fine-grained-tool-streaming-2025-05-14`. On Claude Sonnet 5.6, that header produces a 400 error when the request has a computer use or browser use toolset. Its replacement is `eager_input_streaming: true`, set on each user-defined tool that needs it.

*My code ran without thinking. Which effort level should I begin with?*
Begin with `low`. Otherwise begin with the default, `medium`. The setting is `output_config.effort` (Java and PHP use `outputConfig.effort`, and C# and Go use `OutputConfig.Effort`). Compare cost and quality across levels on your real tasks, since the amount of thinking at a level can differ between models.

*Should I go straight to `max` for the best quality?*
Try it after the other four of the five levels. Claude Sonnet 5.6 at `max` can consume far more tokens without improving the answer. It can also run into `max_tokens` and return no text at all.

*Can the effort level change during a conversation?*
It can, through per-message effort. That feature is in beta and is limited to supported platforms.